**Q: An Owner already revoked a mystery CA on our Claude Enterprise MCP tunnel. Case closed, right?**

Revocation doesn't settle it if the certificate authority (CA) is still unexplained. When nobody can account for a CA listed on the tunnel's page, you work with an Owner through the procedure to revoke an unused certificate. That procedure begins by ruling out an old CA that one of your installs still serves.

If that check explains the CA, you have your answer. If its origin remains unknown afterward, also follow the response for a compromised MCP tunnel, even though the Owner has revoked the CA. Keep in mind that a setup token's holder can add a CA until the token is revoked or expires.